A spending report on Claude Enterprise usage cannot be assembled from session transcripts, since the Compliance API's local and remote session endpoints both omit token counts and cost. Teams that stream Cowork or Claude Code activity to their own collector will find both in OpenTelemetry logging. The other place that provides token usage and cost is the Claude Enterprise Analytics API.